`event.type == "session.status_idle"` is the Python check that ends a client's loop in Claude Managed Agents (beta). It takes over from `response.stop_reason == "end_turn"`, the test that a hand-written loop applies to a Messages API response. The migrated client iterates over the session's event stream and breaks on the idle event, which the session emits when the agent has nothing more to do. Below, `stream` comes from `client.beta.sessions.events.stream(session.id)`.

```python
for event in stream:
    if event.type == "session.status_idle":
        break
```